**Are the dates on a Claude API organization invite Unix epoch integers? I set up my columns for numbers.**

They are strings in the example response, so numeric columns won't fit without conversion. The Claude API's Get Invite endpoint (`GET /v1/organizations/invites/{invite_id}`, a beta organization endpoint) shows three timestamp fields, `invited_at`, `expires_at` and `accepted_at`:

```json
{
  "accepted_at": "2019-12-27T18:11:19.117Z",
  "expires_at": "2024-11-20T23:58:27.427722Z",
  "invited_at": "2024-10-30T23:58:27.427722Z"
}
```

Each value has a date, a `T`, a time with fractional seconds and a trailing `Z`. The number of fractional digits varies in the example: `accepted_at` has three, while `invited_at` and `expires_at` have six. Use a parser that handles both lengths.